**How the Claude Models API answers "does this model support it?"**

Whether a Claude model supports a given capability comes down to one true-or-false value. In the Claude Models API, that value sits in a field called `supported`, the only field of the `CapabilitySupport` object. A supported capability therefore looks like the example below. The broader object that carries a model's capability information is named `ModelCapabilities`.

```json
{ "supported": true }
```